Retrieving a single audio item in Zoom Phone calls for the granular OAuth scope `phone:read:audio`, while listing audio items calls for a different one, `phone:read:list_audios`. Changing an existing item maps to `phone:update:audio`, and removing one maps to `phone:delete:audio`. All four come in unsuffixed, `:admin` and `:master` forms, so deletion can also appear as `phone:delete:audio:admin` or `phone:delete:audio:master`. These endpoints belong to the Audio Library group in `granular-scopes.md`, the OAuth scope reference of the partner-built Zoom plugin for Claude.